**Design note: what two Claude Code activities record and what they leave out**

A dashboard built on the Compliance API's `GET /v1/compliance/activities` feed can show only what each activity carries. Two Claude Code activity types have limits that shape such a design.

The first is `ccr_cross_session_message_accepted`. It describes a message that left one of a user's Claude Code cloud sessions and was accepted by another session belonging to the same user, where the receiving session requires a trusted device. The sender is a cloud session and therefore has no device. The server checked instead that the sending session itself requires a trusted device.

The activity never includes the message text. It offers three identifiers, shown here in abridged form:

```json
{
  "type": "ccr_cross_session_message_accepted",
  "message_id": "csev_01HX...",
  "sender_session_id": "cse_01HX...",
  "target_session_id": "cse_01HX..."
}
```

`message_id` refers to the message as it appears in the receiving session's transcript, so the dashboard should pair it with `target_session_id`. A column for message content would have nothing to display.

The second is `ccr_agent_updated`, logged when a Claude Code agent's configuration is updated. Its `default_source_urls` field reports the agent's default repository URLs after the update, stripped to scheme, host and path. A credential or query parameter in the configured URL will not reach the feed. The field is populated only when "default_source_urls" appears in `updated_fields`, and it is capped at 100 entries. The dashboard should show an indicator whenever `default_source_urls_truncated` is true, since more repositories were granted than the array lists.